**Which string formats does Claude structured outputs support?**

*I'm extracting timestamps, emails and IDs. Do I have to write regexes for all of them, or is there something built in?*

Built-in string formats cover those cases. Claude structured outputs, the feature that holds Claude's JSON to your schema, supports ten of them:

- Time values: `date-time`, `time`, `date`, `duration`
- Addresses and network values: `email`, `hostname`, `uri`, `ipv4`, `ipv6`
- Identifiers: `uuid`

For your data, `date-time` suits the timestamps, `email` suits the addresses, and `uuid` suits the IDs if they are UUIDs. The list applies to JSON outputs and to strict tool use (`strict: true` on a tool) alike. Some rules differ on Claude 5.5 and earlier models.